**Replacing a hand-built "ask a stronger model" tool**

A smart-thermostat company's firmware agent sometimes gets stuck on timing bugs. The team wrote a custom tool that copies the problem to another model and pastes the answer back.

Claude Managed Agents (beta) has this built in. An enabled `advisor` setting in the agent's `multiagent` block gives the session's primary thread an advisor: a model it can consult mid-turn for strategic guidance, such as planning an approach, moving past an obstacle, or reviewing work before finishing. The agent still does the work.

The setting is disabled by default. The object that enables it has exactly two fields, `type` and `model`:

```json
{
  "multiagent": {
    "type": "multiagent_20261001",
    "advisor": { "type": "enabled", "model": "claude-opus-5-6" }
  }
}
```

The agent's own model must not be more capable than the advisor. Advisor models aren't available on Amazon Bedrock.